One endpoint, and no other, is listed as applicable for the zero data retention and HIPAA eligibility of Claude's token-spending control. Its zero data retention status comes with restrictions for Covered Models. Although the control can also be set in Managed Agents, the applicable-endpoints list for data handling contains only the Messages API route, written as `/v1/messages` with `effort`, after the effort parameter that the request uses.